A Specification Enhancement Proposal (SEP) is required in the Model Context Protocol (MCP) project for these kinds of change:

- A new, changed or removed protocol feature or method, such as a new RPC method, a new capability negotiation field or a change to a transport
- Any change that is not backward compatible
- A change to message formats or schema structure
- An interoperability convention supported outside the core specification
- A governance or process change
- Anything controversial or with several plausible designs, such as a change to how authorization works